If a client that follows dynamic workflow runs in Claude Managed Agents (beta) keeps waiting although the session sits idle, look at the idle's stop reason. The basic loop leaves an idle only on `end_turn` with no open run, so two cases need code from the developer. With `budget_reached`, a run that ends during the pause gets the agent's turn only after you raise or remove the budget. With `retries_exhausted`, don't count the work as done: wait for the next idle if the session resumes `running` by itself, and otherwise send a `user.message` or read each run's result from its `workflow_run.status_ended`.